**File reads, path-scoped rules and PostToolUse hooks in Claude Code**

File reads, path-scoped rules and PostToolUse hooks each add to the Claude Code context window while Claude works. Every file Claude reads takes up context. A path-scoped rule, which is a rule tied to certain files, loads automatically alongside the files it matches. A PostToolUse hook that fires after each edit contributes its output as well. A hook that runs Prettier after an edit, for example, puts its output into context.